A mobile fitness coach has room for only a heading while Claude works on a training plan, and its developer has been chopping the first few words off reasoning summaries to fake one. The Claude Messages API can return titles directly. The `thinking.display` field sets which text thinking blocks hold, and the value to use is `"titles"`:

```json
{"thinking": {"type": "adaptive", "display": "titles"}}
```

This value is in beta and needs the `thinking-display-titles-2026-12-01` beta header. When the response is streamed, reasoning blocks hold zero or more thinking titles. Progress update blocks, the other kind of thinking block, hold at most one title.

The app therefore needs to stream in order to get titles in reasoning blocks. Its interface should also cope with a block that has no title at all, and with a reasoning block that has several.